A company that already offers Enterprise Frontier Safeguards (EFS, in beta) to its customers may want identical protection for the prompts its own employees send to Claude every day. That is possible with no different set of terms: the same EFS terms cover it. Staff use runs in an organization kept apart from the one carrying customer traffic, and that separate organization is called the internal organization.